HIPAA readiness on Claude Platform does not extend to the browser use tool, the client toolset (`browser_toolset_20260801`) through which Claude acts on webpages in a browser your application runs. Its HIPAA status is "Not eligible." Even so, requests that include the browser use tool are not blocked. Because the API does not reject a request on these grounds, a developer cannot rely on an error to reveal the missing coverage and has to know the tool's status in advance.